**Q: What happens when Claude Opus 5.6 can't produce output that fits my schema? Will an exception tell me?**

Don't count on an HTTP error. With Claude Opus 5.6 and Claude Sonnet 5.6, output that never matches its schema comes back as a 200 that carries this stop reason:

```json
{"stop_reason": "schema_enforcement_failed"}
```

A success status alone therefore doesn't prove that the output is schema-valid, so read `stop_reason` before you use the result. Amazon Bedrock differs: it reports the same failure as a 400. Code that runs against both the Claude API and Bedrock needs to handle the stop reason in one case and the error status in the other.